**One question, three requests, one total**

Two record lookups followed by an answer add up to three Claude API requests for a single user question, and Claude may think in any of them. To learn what that question cost in thinking, zero a pair of counters when it arrives and update them after every request. In Python, with the SDK's `response` object:

```python
output += response.usage.output_tokens
if details := response.usage.output_tokens_details:
    thinking += details.thinking_tokens
```

The `if` skips responses that lack the details object. The two fields being accumulated are `output_tokens` and `output_tokens_details.thinking_tokens`.